**Checking `allowedAdminConsoleOrgUUIDs` with `/status`**

`/status` in Claude Code confirms a setup that uses `allowedAdminConsoleOrgUUIDs`, the managed setting that makes a computer follow the Enterprise Admin Console where developers need an API key. A developer on one of those computers signs in and runs the command:

```
/status
```

The **Setting sources** row in the result should include `Enterprise managed settings (remote)`.